**Q: I did Reset memory in Claude Desktop 3P, later turned memory back on, and an old detail showed up in my notes again. Isn't a reset permanent?**

The reset does delete the notes, but it doesn't clear sessions that you started before it. In Claude Desktop on third-party (3P), those earlier sessions keep what Claude already read from the deleted notes, and Claude can save it again once you turn memory back on.

Older versions have two more ways for notes to appear after a reset. Before Claude Desktop 20.24353.0, a turn that is under way can save a new note until that turn ends. Before Claude Desktop 19.9903.0, Claude can also save new notes when you continue those earlier sessions.